Adding a second Idira Secure Workload Access trust domain alongside one such as `prod.example.com` brings a different issuer URL and a different set of signing keys. The registration made for the first domain covers that domain only. For workloads in the new trust domain to reach the Claude API through Workload Identity Federation, give it a separate federation issuer.